A legal operations analyst is reviewing the matter log and finds a newly preserved matter where two dates are identical and one field is empty. She wants to know whether that is a mistake.

It is expected. When the legal-hold skill in Anthropic's claude-for-legal litigation-legal plugin first issues a hold, it updates the matter's row in `_log.yaml` like this:

```yaml
legal_hold:
  issued: true
  issued_date: [YYYY-MM-DD]
  scope: "[one-line summary]"
  custodians: [list]
  last_refresh: [YYYY-MM-DD]   # same as issued_date on first issuance
  next_refresh: [YYYY-MM-DD]   # default: issued_date + 6 months
  released: null
```

On first issuance `last_refresh` equals `issued_date`. `next_refresh` defaults to six months after `issued_date`, and `released` starts as `null` until the `--release` mode sets a date. `custodians` lists the people who received the notice, and `scope` is a one-line summary of what they must preserve.